A developer at a regional freight company runs a route-summary service on a k3s cluster in the warehouse's server room. She wants its pods to call the Claude API using an identity that the cluster already gives them.

Workload Identity Federation (WIF) on Claude Platform fits this case. Self-managed Kubernetes clusters, including kubeadm, k3s, OpenShift and on-premise distributions, sign OIDC JSON Web Tokens (JWTs) for pods through projected service account tokens. The cluster's API server acts as the OIDC issuer, the party that signs those tokens.

Nothing about this is specific to k3s: the mechanism is native to Kubernetes, and every distribution uses it. She projects a service account token into the pod, registers the cluster as a federation issuer with Anthropic, and creates a federation rule that matches the token's claims to an Anthropic service account.